**Handling an MCP result that carries no freshness hint**

An older Model Context Protocol (MCP) server may answer `prompts/list` or `resources/read` without saying how long the answer stays valid. The client SHOULD then treat the result as stale at once and fall back on its own caching heuristics or server notifications, which is what clients already did. In protocol terms, an absent `ttlMs` (time to live in milliseconds) defaults to `0`. This backward-compatibility rule comes from SEP-2549 "TTL for List Results", a Standards Track proposal created 2026-04-09 with Final status. Protocol changes made after finalization appear in the current specification, not in the proposal.